# How to run two Claude Code sessions side by side in tmux

This setup gives two Claude Code instances in tmux panes full color and one shared task list.

**1. Let tmux pass truecolor.** When `$TMUX` is set, Claude Code limits itself to 256 colors. The reason is that tmux does not forward truecolor escape sequences unless it is configured for them. Add this line to `~/.tmux.conf` first:

```
set -ga terminal-overrides ',*:Tc'
```

**2. Allow 24-bit output and share the task list.** Run the same lines in each pane:

```bash
export CLAUDE_CODE_TMUX_TRUECOLOR=1
export CLAUDE_CODE_TASK_LIST_ID=checkout-refactor
claude
```

`CLAUDE_CODE_TASK_LIST_ID` is what links the sessions. Instances that carry the same ID coordinate on a single task list, provided that they are sessions that have the Task tools. The name `checkout-refactor` is only an example, and what matters is that both panes use an identical ID.

**3. Know how to go back to 256 colors.** Any non-empty value of `CLAUDE_CODE_TMUX_TRUECOLOR` allows truecolor, and that includes `0` and `false`. This differs from most on/off variables in Claude Code. To bring the clamp back, remove the variable:

```bash
unset CLAUDE_CODE_TMUX_TRUECOLOR
```

**4. Optionally drop syntax highlighting.** If you prefer plain code, set a separate variable:

```bash
export CLAUDE_CODE_SYNTAX_HIGHLIGHT=false
```

Here `false` does work as an off switch. It disables syntax highlighting in diffs, code blocks and file previews. Versions before v2.1.339 apply it to diffs only, so on an older install the variable does not affect code blocks or file previews.